Trial conversations run with the Claude Agent SDK should not get mixed in with the sessions from someone's everyday Claude Code work. Because transcripts are grouped by the project directory of each conversation, the way to keep them apart is to create a folder just for the demo and pass it as the `cwd` option. A Python example, where `DEMO_DIR` holds the path of that folder:

```python
from claude_agent_sdk import ClaudeAgentOptions

opts = ClaudeAgentOptions(cwd=DEMO_DIR)
```